A developer reasons that a Claude API response should start sooner if less of the prompt has to be read fresh, since time to first token covers reading the uncached portion. The reasoning identifies a real component of the wait, yet the resulting difference in seconds may be too small to see when timed. The change in question is caching, and if its measured difference sits inside the noise, the honest result is "can't tell".